**What fields should my CRM export contain for the Claude ZDR eligibility check? Brand names okay?**

Use legal names. The list of your end customers (the companies your platform serves) should give each company's legal name and its primary domain.

Two more items go alongside that export when you prepare to check eligibility for zero data retention (ZDR) on the covered Claude models. Every end customer that you intend to mark as eligible needs a user profile. And if your platform separates traffic by workspace, you need Legacy ZDR; confirm whether you have it before relying on that approach. You'll also need suitable credentials, and Anthropic's eligibility list arrives only after your company accepts the Platform Zero Data Retention terms.